Text matched in a tool result or in Claude's reply can't redirect a Claude Code footer badge to a different origin. Whatever a regex captures is URL-encoded before it enters the link, and the link must keep the origin written literally in its template. With the template `https://issues.example.com/browse/{key}`, a captured `PROJ-1234` fills the last path segment and the origin stays `https://issues.example.com`. A query value can be filled the same way. This rule governs the `url` field of every entry in the `footerLinksRegexes` setting, which belongs in user or managed settings.